**The reason behind covered-model data retention**

Anthropic's covered-model retention policy, effective June 9, 2026, keeps prompts and outputs of Mythos-class models and other designated models for 30 days because some attacks only become visible across multiple requests. Best-of-N jailbreaking is one example: it sends hundreds of slight variations of a prompt in the hope that one will work. State-sponsored espionage and data extortion campaigns are larger patterns that surface only when Anthropic's safeguards classifiers can look across many requests. Temporary retention lets prompts and outputs be analyzed together.